**Step-by-step help for finance tasks with Claude**

Someone who wants to install Anthropic's financial services plugins, do research with PitchBook and FactSet, build models in Excel, or work through a financial analysis workflow can follow step-by-step instructions for each. All four subjects, among others, are handled in the finance tutorials on Claude.com, one of the resources that Anthropic's financial industry guide points readers to.